The tool list of the Kajabi connector for Claude goes beyond courses, email and site pages. It also contains `create_segment`, `create_tag`, `create_automation`, `create_event` and `add_account_user`. These five appear in the connector's Claude marketplace listing together with tools such as `create_course` and `create_broadcast`.